**Building an admin form for editing vault credentials. Which inputs should be editable and which greyed out?**

For an existing credential in a Claude Managed Agents (beta) vault, split the fields like this.

Editable:
- the secret values
- `display_name`
- `injection_location`, on environment-variable credentials only (it chooses whether the secret is substituted into the request header, the body, or both)

Immutable:
- `mcp_server_url`
- `secret_name`
- `token_endpoint`
- `client_id`

Grey out the second group. Changing any of those four means archiving the credential and creating a new one. Don't try to prefill the secret input either, because secrets are write-only and reads return metadata only. An `injection_location` update merges field by field, so this value disables body substitution and leaves `header` unchanged:

```json
{"injection_location": {"body": false}}
```